# Decision guide: which path variable should a Claude Code plugin use?

Claude Code gives plugins three path variables. Choose by asking who owns the file and how long it has to last.

**Did the file ship with the plugin?** Use `${CLAUDE_PLUGIN_ROOT}`. It expands to the absolute path of the version currently installed and suits bundled scripts, binaries and config files. Don't rely on it for files that must persist, because an update changes the path.

**Does the plugin produce the file and need it after an update?** Use `${CLAUDE_PLUGIN_DATA}`. It points to `~/.claude/plugins/data/<id>/`, a directory that Claude Code creates the first time it is referenced and preserves when the plugin updates. Installed dependencies such as `node_modules`, generated code and caches go here. The `<id>` segment is the plugin identifier after every character other than a letter, digit, `_` or `-` has been turned into `-`.

**Does the file belong to the user's project?** Use `${CLAUDE_PROJECT_DIR}`, which expands to the project root and reaches project-local scripts and config files.

| File | Variable |
| :- | :- |
| A script packaged with the plugin | `${CLAUDE_PLUGIN_ROOT}` |
| `node_modules` the plugin installs | `${CLAUDE_PLUGIN_DATA}` |
| A cache to reuse after the next release | `${CLAUDE_PLUGIN_DATA}` |
| A config file kept in the project | `${CLAUDE_PROJECT_DIR}` |

The data directory outlasts updates, but by default it doesn't outlast removal. When you uninstall the last remaining installation of the plugin, Claude Code deletes it. The directory is kept in certain cases, one of which is uninstalling with `--keep-data`.